Showing leadership several homepage positioning directions once took days at Zapier, and design handoffs had to happen before the direction could be judged at all. It now takes minutes, according to the company's Head of Product Marketing, Joe Stych, because he hands first-draft homepage concepting to Claude Cowork. A second change he described concerns coordination: product database queries, messaging docs, and landing pages formerly involved three separate teams, and he now handles all of them within a single Cowork session.